**Q: First day with Claude Platform, and my SDK call came back 401 Unauthorized. What's the standard way to get authentication working?**

A 401 `authentication_error` from the Claude API means an invalid or missing API key, and there are two standard fixes. The first is to set the `ANTHROPIC_API_KEY` environment variable to your key. The second is to log in with the `ant` command-line tool:

```bash
ant auth login
```

After that login, leave the SDK client constructor empty, passing no credential arguments.

If the 401 continues, check whether `ANTHROPIC_API_KEY` and `ANTHROPIC_AUTH_TOKEN` are both set. The API key wins over the token in that case, so a stale key fails even alongside a valid token. Unset the variable you don't intend to use.